Pulpit AI, the Claude-based sermon-to-content tool, cuts pastors' content creation time from hours to minutes, according to Anthropic's case study. The case study also reports an effect on congregations: one sermon becomes multiple pieces of content that provide "spiritual nourishment" throughout the week and cater to diverse learning styles and preferences. CEO Michael Whittle stated the aim: "Our goal is for the local church pastor's voice to be the loudest in a Christian's life."